A marketer for a chain of gyms has sketched a spring promotion with Claude and wants to finish the social posts and the customer email in the Adobe products her team uses.

Adobe describes two routes in its statement on Anthropic's Claude Design product page. According to Adobe, anyone can start concepts in Claude and use the Adobe for creativity connector to take social posts, presentations, flyers and more "from draft to done in Adobe Express." That covers her posts. For the email, Adobe says marketers can turn an idea from Claude Design, Anthropic's product for building visuals from a description, into a personalized, on-brand website or email campaign "in just a few clicks" with Adobe Experience Manager and Adobe Journey Optimizer.